**Our fleet is a mix: some older Intel Macs and some newer Apple Silicon ones. Will I need to maintain two different Claude Desktop packages and sort the machines by chip?**

One build covers them all. The Universal build of Claude Desktop for macOS is compatible with both Intel and Apple Silicon machines, and it supports all Mac hardware.

If you are an administrator on a Team or Enterprise plan deploying Claude Desktop centrally, you can therefore use the Universal build for the Intel Macs and the Apple Silicon Macs alike, without splitting the deployment by processor type.